**If cma-dispatcher isn't allowed to delete Secrets, who cleans up the nonce Secrets it makes for each sandbox? Do I need a cron job?**

Kubernetes garbage collection removes them. On the direct path (`-claim-mode direct`), cma-dispatcher creates a Secret holding a per-sandbox nonce, the value that the sandbox pod presents to prove its identity. Each of those Secrets has an ownerReference to its Sandbox and is garbage-collected through it, so it goes when the Sandbox is deleted.

The dispatcher relies on this because `create` is its only Secrets verb, which leaves it unable to delete one. A long-lived Sandbox can own more than one nonce Secret in the meantime: each re-arm after a dispatcher restart leaves the earlier one in place until the Sandbox itself is deleted.